# Troubleshooting: Structuring Multi-Step Tasks with Claude

**Problem: The task does not fit into one request to Claude.**
This situation comes up often when building applications with Claude. Use one of the two strategies for complex, multi-step processes: a workflow, where calls to Claude follow predetermined steps, or an agent.

**Problem: I can't write down the steps because I don't know what Claude will be asked to do.**
Uncertainty about the exact task or its parameters is the signal to use an agent. Give Claude a goal and a set of tools, and expect Claude to figure out how to complete the goal with them.

**Problem: I'm not sure whether what I built counts as an agent.**
If you provided tools and let Claude work out how to complete the task, it is an agent.

**Problem: I planned an agent, but my interface lets users do only a few set things.**
An app whose UX constrains users to a set of tasks is a case for workflows. The same holds when you can picture the exact flow Claude should follow to solve the problem.

**Problem: I chose a workflow pattern and don't know what comes next.**
The next job is writing the code, because workflows don't implement themselves. A pattern such as the evaluator-optimizer, in which a Producer's output is revised from a Grader's feedback until accepted, is a repeatable recipe for a feature. Its value is as a proven starting point that can save significant time and steer you around pitfalls other engineers have already solved.